Connector file transfers in Claude start out off on Team and Enterprise plans. The feature, which lets a user ask Claude to send files to supported connected apps and save files from them, stays off on those two plans until an owner turns it on. Pro, Max, and Ultra plans, by contrast, have it on.